**A colleague mentioned that Boris Cherny did an interview with someone from Spotify. Who was the guest, and what did they cover?**

The guest was Niklas Gustavsson, Chief Architect and VP of Engineering at Spotify. Boris Cherny, Creator of Claude Code at Anthropic, interviewed him for the Office Hours series in a Q&A titled "Asynchronous coding and the end of the IDE with Spotify." Its introduction names three themes. The first is life after the IDE, the integrated development environment in which programmers edit code. The second is throwing agents at 20 million lines of code, roughly the size Gustavsson gave for Spotify's backend. The third is why the fundamentals still apply.